**Q: Same code, same model (`claude-fable-5-1`). We add a tool mid-chat, and only our recently created account gets a 400. What's different?**

The account's age. From September 1, 2026, the API checked on Claude Fable 5.1 that nothing before a replayed thinking block (reasoning from an earlier turn that you send back) had changed. If `system`, `tools`, or an earlier message was edited, replaying the block returns a 400 error for accounts that are new on or after August 31, 2026. Adding an entry to `tools` is such an edit.

On Claude Models on Google Cloud (Google managed) and Amazon Bedrock, "new" goes by the account's first use of any Claude model there. Keeping `system`, `tools`, and earlier messages unchanged lets the blocks pass the check.